**Q: What's the execution order for setup scripts and SessionStart hooks in Claude Code, and does each one fire on resume?**

The order is fixed when a cloud session starts. The setup script, a Bash script that belongs to the cloud environment, runs first, before Claude Code launches. It applies to cloud sessions only, and it is skipped when a cached environment exists, meaning a filesystem snapshot saved from an earlier run.

SessionStart hooks run after Claude Code launches. They work in both local and cloud sessions and run on every session, resumed ones included. For resumes in an Anthropic-hosted environment, the setup script doesn't run when a VM is restored after being idle, so a SessionStart hook is the better fit for per-session work.